Code generators have burned the lead developer at a tile and flooring retailer before: they produced hundreds of files on wrong assumptions about her services. She needs a customer-facing assistant for the store, perhaps a staff-facing one too, and wants to hear the plan before anything is written.

The `/scaffold-commerce-agent` command works in that order. It belongs to the Claude Code plugin that ships with Claude for commerce, Anthropic's open-source blueprint for commerce agents. In Claude Code she runs:

```
/scaffold-commerce-agent
```

The command first interviews her about her stack and then plays the plan back to her. After that it scaffolds a shopping agent, a merchant agent, or both on the blueprint's reference packages. The shopping agent serves customers inside the retailer's app, and the merchant agent supports the people running the store. The plugin reads the cloned repository as its reference.